**Three findings, no more**

Three is the most findings that a chat summary may contain. The argument for the cap is that a long list of bullets stops working as a summary: nine of them amount to "a table with extra steps." The limit and that phrase come from the output template that guides Claude in report-builder, a skill in the small-business plugin that Anthropic publishes in the anthropics/knowledge-work-plugins repository on GitHub.